`no_violation` is the `determination` that clears a Safety Case, a report of possible misuse under Enterprise Frontier Safeguards (EFS) on Amazon Bedrock. The bucket holder saves the response as `review-responses/CASE_ID.json`, copies `case_id` from the Case file, and leaves both arrays empty. Only these six fields may appear, since a response containing any other field is dropped.

```json
{
  "schema_version": 1,
  "case_id": "<id from the Case file>",
  "submitted_at": "2026-12-17T19:12:40Z",
  "determination": "no_violation",
  "policy_categories": [],
  "verdicts": []
}
```